A language tutor's flashcard generator is a Python script built on the ordinary `Anthropic` client. A colleague hands over an Amazon Bedrock bearer token and asks that the calls go through AWS, ideally without swapping the client class everywhere.

The standard client can stay. Claude in Amazon Bedrock's `bedrock-mantle` endpoint serves the Messages API with the same request body shape as the Claude API, so two settings redirect the client: `base_url` becomes `https://bedrock-mantle.{region}.api.aws/anthropic`, and the bearer token is passed as `api_key`. Model IDs on this endpoint start with `anthropic.`. This route handles bearer tokens only; SigV4 signing needs `AnthropicBedrockMantle`.

```python
from anthropic import Anthropic

client = Anthropic(
    base_url="https://bedrock-mantle.us-east-1.api.aws/anthropic",
    api_key="YOUR_BEDROCK_BEARER_TOKEN",
)

message = client.messages.create(
    model="anthropic.claude-opus-5-5",
    max_tokens=1024,
    messages=[{"role": "user", "content": "Make five Spanish flashcards about travel."}],
)
```